A competitive battlecard, as the competitive-brief skill in Anthropic's marketing plugin defines it, is a one-page reference for sales and marketing teams. The skill's format has ten content sections: Header, Quick Overview, Their Pitch, Strengths, Weaknesses, Our Differentiators, Objection Handling, Landmines to Set, Landmines to Defuse and Win/Loss Themes. After those sections, the skill adds guidance on maintaining the card.